Web search and web fetch are two Claude API tools with different price structures. Web search carries a usage fee of $10 USD per 1,000 searches, charged in addition to the standard token costs of the content it generates. Web fetch has no fee of its own: you pay only standard token rates for the fetched content that becomes part of the conversation context. Both tools cost tokens, but only web search adds a per-use charge.